**Q: I'm leaving my job next month, and our Claude Enterprise owner has enabled member exports. What will my export actually contain, and will it still be useful after I go?**

As a member on a Claude Team or Enterprise plan, you get your own chats plus links to the artifacts you own. The contents of files you uploaded are not in the export.

The links are the part to watch. Artifacts appear as links rather than as copies, and after you leave the organization you may be unable to open them. Opening one requires an active Claude account with access to that artifact. To hold on to a particular artifact, open it while you still have access and export or download it, where that option is available.